**Application Default Credentials tokens for direct HTTP requests**

Application Default Credentials (ADC) is Google's mechanism for locating credentials, and it supplies the access token for raw HTTP calls to Claude Models on Google Cloud (Anthropic managed). Where the gcloud CLI is installed, this command prints a token:

```bash
gcloud auth application-default print-access-token
```

Send the output in an `Authorization: Bearer` header. Because these tokens are short-lived, generate a new one whenever you need it and don't store it.